**User profiles + CMEK: covered?**

Not covered. On Claude Platform, user profile fields such as `name` and `metadata` are encrypted with Anthropic's key, even when you've set up customer-managed encryption keys (CMEK). The user profiles feature stays available, and its fields are encrypted, but your key isn't the one protecting them.

There is one warning to follow: don't store sensitive personal data in profile `metadata`. If your code fills `metadata` automatically from your own user records, look at which values it copies in, since turning on CMEK doesn't move that field under your key.